Auto-generated YouTube captions can be turned into transcripts by extracting them straight from the browser, for individual videos as well as playlists. One Claude skill takes this approach, and its description reads "no API key, no external service, completely free." That skill is `youtube-transcriber`, the only item shown under "What's included" on the Claude marketplace page for the YouTube Transcriber plugin.